**A directory of destinations for the Claude Enterprise MCP tunnel stack**

The tunnel stack is the software you deploy to run an MCP (Model Context Protocol) tunnel in Claude Enterprise. It needs DNS and outbound access, and no inbound firewall rule has to be opened for it. Each entry below starts from a destination of one of its three named components.

**`elm.relay.anthropic.com` and `maple.relay.anthropic.com`.** The caller is `tunnel-client`, the tunnel client. It holds long-lived connections to these Anthropic relay hostnames at runtime, on 443 TCP. A firewall that filters by name can list both, or it can replace the pair with `*.relay.anthropic.com`. Anthropic gives notice ahead of adding a hostname. With the wildcard in place, the addition requires no firewall edit.

**`api.anthropic.com`.** The caller is `setup`, the setup component, also on 443 TCP. The first installation is not its only use. Any run that uses a setup token makes this connection, and replacing the certificate authority (CA) later counts as one of those runs.

**Your MCP servers.** The caller is `mcp-proxy`, the stack's proxy, at runtime. This entry has no fixed port, because the port and protocol come from the routes you configure.

The route-defined entry is the only exception on ports. Every connection to Anthropic uses 443 TCP, and so does the traffic around an install or upgrade: the connection to the registry (`us-docker.pkg.dev` or your own mirror) and the verification that cosign performs.